**First plugin call fails: checking the organization**

A first request to `GET /v1/organizations/plugins` can fail for reasons tied to the organization itself. The Plugins API serves Claude Enterprise organizations only, and any other type receives `400` with `this endpoint is not supported for this organization type`. An organization that lacks enablement for the API sees the endpoints behave as if they were never there. The status in that case is `404`, identical to the one for a resource that cannot be found.